**Why one folder's instructions updated and another's didn't**

Ingrid maintains a monorepo and edits two instruction files during a Claude Code session: the CLAUDE.md in the billing folder and the one in the search folder. The billing edit takes effect, while the search edit doesn't.

Timing explains the difference. Claude Code reads the project-root and user-level CLAUDE.md at session start, but nested CLAUDE.md files in subdirectories, and rules with `paths:` frontmatter, load later, on demand. The billing file hadn't loaded when Ingrid changed it, and an edit made before loading takes effect. The search file had already loaded. From that point its content is part of the conversation history, so a mid-session edit doesn't retroactively change it. To have such an edit count in the current session, Ingrid makes it before the nested file or rule loads.